The Claude Security Plugin's GitHub Action, when run through a cloud provider, requires the account to serve three models. Claude Fable 5.2 runs the scan unless the `model` input names another model. Claude Sonnet 5 is named by the `default_sonnet_model` input, and Claude Opus 4.8 by `default_opus_model`. To start without Fable, set `model:` to the same value as `default_opus_model`, as in this example with the Google Cloud model names:

```yaml
          model: claude-opus-4-8
          default_sonnet_model: claude-sonnet-5
          default_opus_model: claude-opus-4-8
```